# Annotated Config: What `jwt_issuer` Does for Claude API Federation

This excerpt of SPIRE Server's `server.conf` shows only settings relevant to Anthropic's Workload Identity Federation (WIF). It assumes the SPIRE OIDC Discovery Provider already runs and that the federation issuer uses `discovery` mode.

```text
server {
    trust_domain         = "prod.example.com"
    jwt_issuer           = "https://oidc-discovery.prod.example.com"
    default_jwt_svid_ttl = "5m"
    # ...
}
```

**The `jwt_issuer` line.** This value becomes the `iss` claim on each JWT-SVID, the signed token that carries a workload's SPIFFE identity. It has a counterpart at Anthropic: the `issuer_url` of the federation issuer must be the same string. In `discovery` mode, both equal the public URL of the trust domain's OIDC discovery endpoint, here `https://oidc-discovery.prod.example.com`.

**The line you won't find.** Anthropic requires an `iat` claim as well as `iss`, yet the file has no setting for it. SPIRE adds `iat` automatically.

**What the excerpt does not settle.** A matching `jwt_issuer` is one of three SPIRE-side requirements. The other two concern the workload:

- It needs a SPIRE registration entry.
- It needs a means of fetching a JWT-SVID with the Anthropic audience.

**The audience.** That value is always `https://api.anthropic.com`, and it is requested when the token is fetched. Use it wherever an audience is named:

| Place | Where the value goes |
|---|---|
| spiffe-helper | `jwt_audience` |
| SPIFFE Workload API | the `FetchJWTSVID` call |
| Anthropic federation rule | the `audience` matcher |

Two URLs are therefore in play with separate jobs. The discovery URL is the issuer, and `https://api.anthropic.com` is the audience.